**Keeping each teammate to its own job**

Team members with different jobs do not have to share one prompt or one toolset. A web researcher needs search, a librarian needs to read local files, and a pricer needs a rules file plus a seat count. Their answers differ too, since a list of market priorities looks nothing like a set of pricing options. The Claude Cookbook recipe "Multiagent: coordinate a specialist team" handles this in Claude Managed Agents (beta) by configuring every specialist subagent individually, giving it a dedicated system prompt, a dedicated output shape, and only the tools its role requires.